**`listSharedSpaceChannels` and `updateSharedSpaceChannels`**

`listSharedSpaceChannels` and `updateSharedSpaceChannels` are the two Zoom Team Chat API operations on a shared space's channels path. The first is a GET that lists the channels of the space given by `{spaceId}`. The second is a PATCH, and the Zoom plugin's Team Chat reference summarizes it as "Move shared space channels".

```
GET   /chat/spaces/{spaceId}/channels  listSharedSpaceChannels
PATCH /chat/spaces/{spaceId}/channels  updateSharedSpaceChannels
```